**Q: The output file from my background build is huge, and `Read` on `claude mcp serve` only gives me the start. How do I get the tail?**

Use two `Read` calls with `offset` and `limit`, which work at any file size. In both, `file_path` is the path from the result's `backgroundOutputPath` field (Claude Code v2.1.295 or later).

1. Call `Read` with `offset` set to `1` and `limit` set to `1`, and take `totalLines` from the result.
2. Call `Read` again with `offset` set to `totalLines` minus nine and `limit` set to `10`. This returns the last ten lines.

For a file with 500 lines, the second call uses an `offset` of 491. If you ended your command with a marker, as in `npm test; echo DONE`, look for that string in those ten lines to know the command is finished.